A failed setup is the first case to consider after you configure an HTTP forward proxy for a Claude Enterprise MCP tunnel, and it starts with running setup again. The moment setup passes, revoke any setup token, since its holder can add or revoke a certificate authority (CA) on the tunnel. Next, finish the install or procedure that failed, followed by whatever remains of the repair you were following. Last, use the tunnel client's `doctor` command, which reports how the client connects to Anthropic, to check that it goes through the forward proxy.